A budget update is what restarts a Claude Managed Agents session that is idle with `stop_reason: budget_reached`. Once the platform accepts the update, the paused work resumes automatically, and the client does not send a follow-up event to wake the agent. Events cannot substitute for the update. None of them resumes a session paused at its cap: `user.message` returns a 400, and `user.interrupt` is accepted but ignored.